A colleague pasted half of a bulk-job snippet into chat, and now a developer at a wine subscription club sees Python complain that `Request` and `MessageCreateParamsNonStreaming` are undefined. The goal is tasting notes for every bottle in the cellar list, submitted to Claude together.

Both names are types that the Anthropic Python SDK provides for the Message Batches API, which processes Messages API requests asynchronously. They live in two different modules, so two import lines are needed:

```python
from anthropic.types.message_create_params import MessageCreateParamsNonStreaming
from anthropic.types.messages.batch_create_params import Request

item = Request(
    custom_id="bottle-1",
    params=MessageCreateParamsNonStreaming(
        model="claude-opus-5-6",
        max_tokens=16000,
        messages=[{"role": "user", "content": "Write a tasting note for a dry Riesling"}]
    )
)
```

`MessageCreateParamsNonStreaming` holds the model, token limit and messages, while `Request` wraps those parameters with a `custom_id` label. A list of such items goes to `client.messages.batches.create(requests=[...])`.